Before Claude closes, risk-accepts or reports on any regulatory gap, it needs the record of tracked gaps. In the Regulatory Counsel plugin (`regulatory-legal`) of Anthropic's claude-for-legal repository, that record is `gap-tracker.yaml`, kept at the following location:

```
~/.claude/plugins/config/claude-for-legal/regulatory-legal/gap-tracker.yaml
```

Reading this file is the first thing Claude is told to do by the `/gaps` skill, the plugin's tracker of gaps that have been flagged and not yet closed.